Search in Close CRM is represented by four tool names when Claude is connected to it. Two of them name a kind of data, `activity_search` and `lead_search`, while the other two are `perform_search` and `paginate_search`. In the same list are two names with an `org_` prefix, `org_info` and `org_users`, along with the entry `mcp.read`. These seven names belong to the tool list that the Claude marketplace gives for the Close MCP server, a Model Context Protocol (MCP) interface.